Marcus leads a platform team and wants to limit which folders his engineers can move a running Claude Code session into. Reviewing the options, he also asks whether such a limit is something that restrains Claude's own tool calls.

`Cd` permission rules in Claude Code control which directories the `/cd` command can move the session to. `Cd` is not a model-invocable tool: Claude can't call it, and the rules apply only when the user runs `/cd`. They govern what the engineer types, which suits the first half of his goal. For example, this rule blocks `/cd` into `~/legacy` and any directory under it:

```json
{
  "permissions": {
    "deny": ["Cd(~/legacy/**)"]
  }
}
```

Marcus should not treat that entry as a control over Claude's tool calls, because it applies only when a person runs `/cd`.